The error code `skill_read_blocked_undecryptable` belongs to the Claude Messages API (`POST /v1/messages`) and carries HTTP status 409. It appears in `error.details.error_code` when the request names a custom skill and that skill is stored under an encryption key state that the workspace cannot currently decrypt. The code concerns how the skill is stored relative to the workspace's encryption key state.